**Q: My assistant needs tickets from one MCP server and charts from another. Will I have to split that into separate Claude calls, and is it text only?**

Neither restriction applies. The MCP connector, a beta feature of the Claude Messages API for reaching remote Model Context Protocol (MCP) servers, can connect to multiple servers in a single request. It can also get images from MCP tools, such as charts and screenshots.

To attach both servers, add one entry for each to the `mcp_servers` array and give each a unique `name`. Every name must be referenced by exactly one `mcp_toolset` in the `tools` array, so two servers mean two toolsets. Both servers also have to be publicly exposed through HTTP, with URLs that start with `https://`.